**Telling 3P data apart from standard Claude Desktop data**

Standard Claude Desktop and Claude Desktop on third-party (3P) have separate directories for application data, although some locations in the user's home directory fall outside the 3P directories and are used by both. To find the 3P data on a Linux machine, open `~/.config/Claude-3p/`. On a Mac, the path is `~/Library/Application Support/Claude-3p/`, and on Windows it is `%LOCALAPPDATA%\Claude-3p\`. All three paths end in a folder named `Claude-3p`.